**Claude mentioned a file in the chat and I'd like to tweak it by hand. Can I do that in the Claude Desktop Code tab? I tried `.mcp.json` and couldn't type.**

Clicking a file's path in the chat opens it. In a local session, the file pane lets you edit files that are inside the session's working directory, but a few are kept view-only, and `.mcp.json` is one of them. `.claude/settings.json` is another example. To change a file like that, open it in a different app: right-click its path and use **Open in** to send it to an installed editor such as VS Code, Cursor, or Zed.